**I've put the sites I don't trust in `blocked_domains` on my managed agent's web tools. Am I covered?**

Not for security purposes. In Claude Managed Agents (beta), a `blocked_domains` list on `web_search` or `web_fetch` stops the hosts you name and their subdomains. Every other host remains reachable as far as that list is concerned.

The content you meant to exclude can therefore still get to the agent through a web archive, a cache, a mirror, or a related domain you didn't list. Switch to `allowed_domains`, which works the other way round: you name the hosts you trust, and the tool is limited to them.